Moving from Clarity aggregate observations to a controlled UX experiment, with outcomes, sample assumptions and guardrails all spelled out, is the purpose of one of the 14 skills in the Microsoft Clarity Skills plugin. Automations.app made that plugin for the Claude marketplace, and the skill responsible for this experiment design is clarity-experiment-design.